Ben, a site reliability engineer, juggles several Claude Code sessions. Some he types into directly and others run as background jobs. Switching between terminal tabs, he loses track of which sort he is looking at, and he had started renaming tabs by hand to remember.

The `/status` command answers the question. Claude Code 2.1.221 (August 4, 2026) changed it to show the session kind:

```
/status
```

The kind is either `interactive` or a background job, and a background job is further labeled `attached` or `unattended`. So Ben will see one of three values: `interactive`, `attached`, or `unattended`. If his output has no session kind, `claude --version` tells him whether the install predates 2.1.221.